**Degraded state in Claude Desktop with a bootstrap server**

The degraded state is how Claude Desktop starts when it cannot get configuration from its bootstrap server, the organization-hosted endpoint that returns per-user settings. It occurs if the user has not yet signed in, or if the fetch fails with no cached response from the current session. In this state no inference provider is configured, and the app prompts the user to sign in. The exception is a device that can use its own inference connection.